An existing project that should move to Claude Opus 5.6 can get Claude's help through short plain-language requests to the `/claude-api` command. One request checks for breakage and leaves the code alone:

```text
/claude-api list what breaks moving to claude-opus-5-6. Don’t edit code.
```

Another carries out the migration:

```text
/claude-api migrate this project to claude-opus-5-6
```

Similar requests to `/claude-api` can update the project's prompts, fixing only behavior the developer confirms, or build a small new app on `claude-opus-5-6`.